Marking a demand letter as a settlement communication does not settle whether it is protected, since protection depends on conduct and context, not on the label, and has to be verified against the rule that applies in the forum. To record this, the triage template of `/demand-received`, a skill in the litigation-legal plugin of Anthropic's claude-for-legal repository, includes a settlement-communication framing field whose possible values are labeled, substantively, neither and ambiguous.